Claude Managed Agents splits its endpoints into two groups for rate limiting. Read endpoints, such as retrieve, list, and stream, allow 1,200 requests per minute. Create endpoints, such as those for agents, sessions, and environments, allow 300 requests per minute. Both limits apply to each organization, and both are separate from the rate limits of the Claude Messages API.